**Exempted users are losing idle sessions**

Rafael, an IT lead at a shipping company, exempted a few analysts from session cleanup with a single setting. Now they report missing chats.

That setting, `sessionRetentionHold`, is deprecated in Claude Desktop on third-party (3P). The app stopped reading it at 12:00 PM Pacific Time on December 17, 2026, and it deletes the covered users' idle sessions under the periods set for them. Deleted sessions can't be recovered.

Rafael should now change the three idle-period keys for the same users: `chatSessionRetentionDays`, `taskSessionRetentionDays`, and `codeSessionRetentionDays`. The longest period is `3650`. On a Claude apps gateway, and for devices before Claude Desktop 19.28495.0, he uses `coworkSessionRetentionDays`, the earlier name of `taskSessionRetentionDays`. Once the change has reached the devices of every covered user, he removes `sessionRetentionHold`.